**Q: I maintain a Claude Code plugin. Is there a built-in way to tag releases? And how would users find out that an update to my plugin was held back?**

A: Claude Code 2.1.118 addressed both. For releases it added this command:

```bash
claude plugin tag
```

It creates release git tags for plugins, with version validation. For held-back updates, the same release began reporting the case where auto-update skips a plugin because of another plugin's version constraint. That skip appears in two places: `/doctor` and the Errors tab of `/plugin`.